**Update Bundle and running sessions (Claude Tag)**

Update Bundle is the endpoint of the Claude Tag beta organization API that can change a Bundle's `instructions`, along with its name and description.

```
POST /v1/organizations/claude_tag/bundles/{bundle_id}
```

A change to the instructions does not reach every session. Sessions that start after the change use the new instructions. Sessions that were already running at that moment keep the instructions they started with.